**Keeping the built-in browser closed with an all-object allowlist**

An egress allowlist made only of objects, such as `{ "host": "*", "tools": ["WebFetch"] }`, places no limit on where Claude goes in the built-in browser of Claude Desktop on third-party (3P) or on what previewed pages load. Those two features, along with MCP Apps, disregard object entries in `allowedEgressHosts` and behave as though the key were unset when nothing else remains. Objects are available in version 20.3155.0 or later. Two steps close these features again: keep `builtinBrowserAllowedDomains` empty, and add a plain entry matching no website, which is `"none.invalid"`.